Tomás needs to change a function called `process` in a large application, and before touching it he wants to know where it is defined and which code calls it. A plain text search is little help, because the word appears in comments, strings and unrelated classes. For this kind of lookup in Claude Code, he can install a code intelligence plugin for his programming language. The plugin gives Claude precise "go to definition" and "find references" navigation. The first finds where a symbol is defined, and the second finds the places that use it. That precision helps when asking Claude Code to find the code related to a feature. The plugin should be the one for the language the project is written in.